**Troubleshooting: giving Claude Code the same information again and again**

Each entry covers a case where a developer repeats manual work that a Claude Code feature already handles.

**Symptom: every session begins with the same explanation of the repo.**
You have told Claude "we use pnpm, not npm" for the fifth time.
*Fix:* Open the repo, run `claude`, and type `/init`. Claude reads the project structure and produces `CLAUDE.md`, a file holding the build commands, architecture and conventions. One run per repository is enough, because future sessions in that repo start from the file automatically.

**Symptom: Claude gets a team-specific detail wrong.**
It suggests deploying from `main`, but your team deploys from `release`.
*Fix:* Begin the correction with "remember that…":

```
remember that we deploy from the release branch, not main
```

Claude saves the fact to auto memory, where it keeps things it has been told to remember, and begins every future session knowing it.

**Symptom: you paste hundreds of lines into the prompt so Claude can see a file.**
*Fix:* Type `@` followed by the file path. This is an @-reference, and it pulls the file directly into context. Whole directories can be referenced the same way, and one prompt can name more than one file:

```
the styles in @src/components/Button.tsx look off, check against @docs/design-system.md
```

**Symptom: you want to reference a file but cannot recall its path.**
*Fix:* Type `@` and press Tab. Autocomplete shows every file in reach, and you choose from that list.